A test engineer named Hana has a full screenshot of a browser window's visible area and wants to point at one spot on it. Her question is where the measurements start and whether they match the picture.

The Claude Messages API describes such a point with a `BrowserCoordinateTarget`. The object has `type: "coordinate"` and two numbers. The `x` value counts pixels from the left edge of the viewport, and the `y` value counts pixels from the top edge. Both have a minimum of 0, so negative positions are not valid. The point is expressed in viewport pixels, which is the same frame as a full-viewport screenshot, so Hana can read positions straight from her image.

A spot 220 pixels across and 90 pixels down is written as:

```json
{ "type": "coordinate", "x": 220, "y": 90 }
```